**Sampling Anthropic SDK spans by HTTP method or route**

An application that wants its OpenTelemetry sampler to treat Anthropic SDK calls differently by endpoint has the needed values available at span creation. For spans of the form `anthropic.<resources>.<method>`, such as `anthropic.models.list`, the SDK records the request's HTTP method and route as it opens the span. A sampler can base its decision on these two attributes, which are named `http.request.method` and `http.route`.